Suppose a team wants a clean container for every agent session in Claude Managed Agents, with tool execution hosted on its own machines. Polling and tool execution then need to live in different places. A small orchestrator process takes `work` items from the mid-level work poller and launches a new container for each one, and the tools run inside that container. The alternative, where a single process both polls and executes tools, is the SDK's `EnvironmentWorker.run()` loop.